**Q: When the litigation plugin finishes interviewing me, how does it turn my answers into a file? What happens to questions I skipped?**

The cold-start-interview skill in the litigation-legal plugin (GitHub repository anthropics/claude-for-legal) has Claude write your answers into a practice profile, the configuration file that later skills read. It lives in the plugin config at `~/.claude/plugins/config/claude-for-legal/litigation-legal/CLAUDE.md`. The layout comes from a template, `${CLAUDE_PLUGIN_ROOT}/CLAUDE.md`, which serves as the scaffold for the profile's sections. Every section you answered gets filled in. A section you skipped is left with the marker `[PLACEHOLDER]`. Claude also puts a date in the footer.